A Claude Code session can gain another working directory after it has started, either through `/add-dir` or through the SDK's `register_repo_root` control request. To run a handler automatically when that happens, a user defines a hook (a shell command, HTTP endpoint, MCP tool call, LLM prompt or subagent) on the event that both routes fire, `DirectoryAdded`.